Eleven skills divide up the intellectual property work in Anthropic's claude-for-legal repository on GitHub. Setup belongs to cold-start-interview. Enforcement is covered by cease-desist, takedown and infringement-triage, while first-pass screening is handled by clearance, fto-triage and invention-intake. Agreements and open source licenses go to ip-clause-review and oss-review, registrations and renewals go to portfolio, and multi-client practices use matter-workspace. Together these make up the skill set of the IP Counsel Plugin, named `ip-legal`.